**Q: Our identity provider stuffs every group membership into its JWTs, and they've become huge. Is there a size cap when exchanging one for a Claude API token? Any signing rules too?**

Yes to both. In a Workload Identity Federation token exchange (`POST /v1/oauth/token`), your provider's JWT travels in the `assertion` field, and it can be at most 16 KiB. Tokens over that size need fewer or smaller claims.

Signing has to be asymmetric, from the RSA or ECDSA families. Anthropic accepts nine algorithms: ES256, ES384, ES512, RS256, RS384, RS512, PS256, PS384, and PS512. The HMAC algorithms `HS256`, `HS384`, and `HS512` are rejected, and so is `none`, which rules out unsigned tokens.